Some teams reach Claude Code through Amazon Bedrock, Google Cloud's Agent Platform, or Microsoft Foundry. That access alone isn't enough to have Claude review their GitHub pull requests with Code Review. Whichever of these cloud providers the developers work through, the team still needs a Claude organization on a Team or Enterprise plan to use the feature.